An auction house runs an appraisal agent in three setups, and only one of them fails to open past-sale listings. The failing setup is the one with outbound traffic locked down.

In Claude Managed Agents, the environment (the container template that a session uses) decides whether `web_search` and `web_fetch` are restricted. Both tools execute on Anthropic's servers, yet `limited` networking still applies its `allowed_hosts` list to them. An environment with `unrestricted` networking does not limit these tools, and neither does a self-hosted environment, where tool execution happens in the developer's own infrastructure.

That explains the pattern: the open setup and the self-hosted one read listings freely. To repair the locked-down one, the developer adds the listing sites to `allowed_hosts` and to the tool's `allowed_domains`. A host added to `allowed_hosts` becomes reachable from the sandbox as well.